Advice without delegation takes three explicit settings in Claude Managed Agents (beta). Turning on the advisor (the model the primary thread consults for guidance) is not enough, because subagents and workflows stay active unless switched off. The Python call below makes a solo engineer agent by enabling `advisor` and disabling `subagents` and `workflows` inside a `multiagent` block of type `multiagent_20261001`.

```python
agent = client.beta.agents.create(
    name="Backend engineer",
    model="claude-sonnet-5-6",
    system="You implement backend features end to end.",
    multiagent={
        "type": "multiagent_20261001",
        "advisor": {"type": "enabled", "model": "claude-opus-5-6"},
        "subagents": {"type": "disabled"},
        "workflows": {"type": "disabled"},
    },
)
```